**Deactivate is unavailable for two people in our Claude for government org admin portal. Works fine for everybody else. Bug?**

It is probably intended, because **Deactivate** is off for two kinds of account. For a Primary Owner, it stays off until their role is changed. For a tenant administrator, a separate tenant-level membership managed on the Admins page, it stays off until their admin access is removed.

An Owner can't remove the Primary Owner role, and nobody can change their own role. Another Primary Owner can do it, and so can a tenant administrator unless your organization manages its own billing account. The only active Primary Owner can't be demoted, so promote a second person to Primary Owner first.